**Q: I've always used the `agent` setting in my Claude Code plugins and planned to put it in a new one. Now Claude Code is showing a message about it. Is that setting still current?**

No, a plugin's `agent` setting is deprecated in Claude Code. Claude Code flags it with this message:

```text
A plugin's `agent` setting is deprecated
```

The message is about the plugin's own `agent` setting, so that is the part of the plugin to look at when you see it. A related message, `Plugin "<name>" set this session's agent`, concerns the same `agent` setting. Take the deprecation into account before you add the setting to your new plugin.